An admin on claude.ai who wants to turn off a model for just one product, such as Cowork in the Claude Desktop app, won't find that option where organization model restrictions are set. The same goes for an admin looking to disable a Haiku model or a model that isn't generally available, because no switch is provided for either. These are limits of the **Organization settings > Models** page at claude.ai/admin-settings/models.